Three chunks of reasoning came back one after another in a catering-quote assistant, and two of them looked repetitive. A developer added a step that removes the near-duplicate before the history is resent. Requests began failing with a 400 error.

Those chunks are a run of consecutive thinking blocks, and the Claude API needs the run intact. Editing a block, changing the order, or dropping part of the run returns a 400 error. The response's `content` belongs in `messages` as one unchanged assistant message.

Some trimming is permitted. Outside a tool loop, thinking from earlier turns may be left out, but not a block that sits between two blocks being kept. If the assistant keeps blocks from turns one and three, it can't drop one from turn two. When returning tool results, every thinking block of the turn in progress is required.